When an application needs its Zoom Team Chat messages to look as though a person typed and sent them by hand, it sends them as an authenticated user. A CI/CD notification such as "Build #123 completed successfully" then appears under that user's name. The Zoom Plugin's API Selection Guide identifies the interface that provides this user-level messaging as the Zoom Team Chat API.